Priya is building a Flutter app for a tutoring company, with live video lessons inside it. Each of her screens reacts to session activity in its own way, and she wants one clear arrangement before she adds more features.

The partner-built Zoom plugin, a Claude plugin in Anthropic's anthropics/knowledge-work-plugins GitHub repository, covers her case. Its video-sdk skill contains a Flutter example for the Zoom Video SDK titled "Event Handling Pattern", and the example opens with this advice: "Bind the SDK event listener early and route events through one reducer/state manager."

That sentence asks two things of her. The event listener, the code that receives the SDK's events, should be attached early. Every event it receives should then pass through a single reducer or state manager, one place that turns events into app state, instead of being handled separately on each screen.